The speed-to-lead skill in Anthropic's Small Business plugin sets two further rules for sorting inquiries into its Hot, Qualified, Unclear and Out of scope buckets. The first is "Out of scope is about fit, not about tone": a rude inquiry that fits is still qualified, and Claude is to route it and let the owner decide. The second is "One inquiry, one bucket": when someone asks about three things, the sort is based on the one with the highest value.